# Questions from existing users about the switch to Claude Tag

These answers are for people who used the earlier Claude in Slack app and whose workspace now runs Claude Tag.

**Do I have to link my claude.ai account again?**
No. If you linked it before, that connection stays, and your direct messages with Claude depend on it.

**Whose account do my DMs use now?**
Yours. One-to-one direct messages continue to run on your own claude.ai account, as they did before. Claude Tag's shared team identity is used in channels.

**What happens when I reply in a channel thread?**
The earlier app spawned a session for each request. Claude Tag keeps one persistent session for each thread, and the channel shares it, so anyone can reply in the thread to steer the work.

**Does Claude remember anything now?**
The earlier app had no memory. Claude Tag has memory per channel, and it also has workspace notes shared from public channels.

**Can it do ongoing work?**
Yes. Claude Tag supports routines and channel watching. The earlier app offered no standing work.

**Did our restrictions reset?**
They did not. Existing Claude in Slack settings, namely allowed users and the verified-domain restriction, carry over to Claude Tag.

**Does someone need to reinstall the Slack app?**
Usually not. The exception is an older install that predates a permission Claude now uses. In that case the reply to `@Claude connect` reports it during pairing, and a Slack admin follows the install link in the reply and approves the consent screen. That installs over the app already in place.